Claude in Amazon Bedrock is the choice for AWS-operated Claude. It suits organizations in regulated industries that require FedRAMP High or need AWS as their sole data processor, and those organizations should use it in place of Claude Platform on AWS. The reason lies in who runs each product: Bedrock sits entirely on AWS-controlled infrastructure with AWS as the operating party, whereas Anthropic operates Claude Platform on AWS.